`BetaManagedAgentsWebFetchToolConfigParams` covers only the `web_fetch` tool of the Claude Managed Agents agent toolset, and `BetaManagedAgentsWebSearchToolConfigParams` covers only `web_search`. The PHP SDK configures the two tools independently. Turning both off therefore takes two entries in the toolset's `configs` array, each with `enabled: false`. The form shown needs SDK 1.0.0+, since earlier versions require a `type:` argument on most `::with()` calls.

```php
use Anthropic\Beta\Agents\BetaManagedAgentsWebFetchToolConfigParams;
use Anthropic\Beta\Agents\BetaManagedAgentsWebSearchToolConfigParams;

$configs = [
    BetaManagedAgentsWebFetchToolConfigParams::with(enabled: false),
    BetaManagedAgentsWebSearchToolConfigParams::with(enabled: false),
];
```